# Troubleshooting: Claude Code won't create a cloud session under `--restricted`

**Symptom.** You launched Claude Code with the `--restricted` flag, tried to create a cloud session from that session, and got this line:

```text
Cloud sessions cannot be created from a --restricted session: they would not enforce it.
```

**Cause.** The `--restricted` flag puts the Claude Code process you started into restricted mode. A cloud session would run outside that process, so restricted mode would not be enforced there. Claude Code therefore declines the request.

**Is there anything to clean up?** No cloud session was created. The refusal is made on the client, before Claude Code contacts the server.

**Fix.** The options depend on who decides how `claude` gets launched:

1. Stay in the restricted session and run the task locally. This works even when someone else controls the launch command.
2. If the launch is under your control, open a new session without the flag and create the cloud session from that one:

```bash
claude
```

**A different error on older versions.** The flag did not exist before Claude Code v2.1.248. On an earlier version, this command never reaches the refusal above:

```bash
claude --restricted
```

Those versions reject `--restricted` itself with an unknown-option error. An unknown-option error for this flag points to a version older than v2.1.248, while the `they would not enforce it` message comes from a version that has the flag and is applying it.